A rejected save while turning on Enterprise Frontier Safeguards (EFS, beta) for a Claude Platform on AWS workspace can trace back to a chain of two dependencies. EFS brings Access Transparency with it for any workspace that lacks it, and Access Transparency, which logs when Anthropic personnel access the data it covers, needs the Compliance API to be on. When the Compliance API is off, Anthropic refuses the save. Keep in mind before saving that the step is irreversible in one respect: Access Transparency can't be turned off once it is on.